After an acquisition, an M&A counsel adds a Delaware subsidiary to the company's records, but the paperwork in hand does not say whether it is a corporation or an LLC. He is tempted to enter March 1 and move on.

Anthropic's entity-compliance skill, in the corporate-legal plugin of the anthropics/claude-for-legal repository, describes why that guess is risky. By its account, March 1 is the corporation deadline, while a Delaware LLC files no annual report and owes its tax June 1. Recording March 1 for an LLC can produce spurious "overdue" flags that mask the actual June 1 exposure, or lead a user to treat the corporation rule as universal and miss the June 1 LLC deadline. When the entity table lists a Delaware entity without a type, the skill tells Claude to flag it as `type_unknown` and ask him to confirm before computing either deadline.